# How to control Claude's access to MCP server resources in Claude Desktop on 3P

Besides tools, a managed MCP server can offer resources, such as documents. Starting with Claude Desktop 20.24353.0, Claude can list and read those resources in tasks and chats, and it asks the user before each list and each read. Tasks that skip all approvals (the **Skip all approvals** permission mode, which is off until `skipApprovalsEnabled` is `true`) are the exception: there Claude lists and reads without asking by default.

You control this through the `toolPolicy` of the server's `managedMcpServers` entry. Only the `"*"` entry covers resources, so blocking a tool by name leaves them reachable.

## Keep Claude away from the resources

1. Before devices update to 20.24353.0 or later, set `"*"` to `"blocked"`.
2. Add each tool that Claude may still use by its name, as `"ask"` or `"allow"`.

The tool names below stand in for the names your server lists.

```json
"toolPolicy": {
  "*": "blocked",
  "search_tickets": "allow",
  "update_ticket": "ask"
}
```

This deny-by-default pattern doesn't work on a marketplace plugin's own server, where the wildcard `"blocked"` outranks an exact `"allow"`.

## Keep the resources, with a prompt in every task

If resources should remain available and Claude should ask even in tasks that skip all approvals, set the wildcard to `"ask"`:

```json
"toolPolicy": {
  "*": "ask",
  "search_tickets": "allow"
}
```

The wildcard has a second effect: Claude asks before every call to a tool that has no entry of its own. In this policy `update_ticket` has no entry, so each call to it needs approval, while `search_tickets` follows its own `"allow"`.